**Q: I figured `str_replace` in Claude's text editor tool was forgiving about spacing, so a couple of spaces more or less wouldn't matter. Is the match fuzzy?**

No, it is exact. In the `str_replace` command of the Claude API's text editor tool (`str_replace_based_edit_tool`), the `old_str` parameter holds the text to be replaced, and it must be identical to what the file contains. Whitespace and indentation are part of that comparison. For example, this input includes four leading spaces in `old_str`, and those spaces have to be present in the file too:

```json
{
  "command": "str_replace",
  "path": "primes.py",
  "old_str": "    for num in range(2, limit + 1)",
  "new_str": "    for num in range(2, limit + 1):"
}
```

If the file had a tab in place of those spaces, this `old_str` would not match it.